**Code review: a daily report workflow for the Claude Code GitHub Action**

A teammate submitted this step for a morning rollup, in a job triggered by `cron: "0 9 * * *"` (9:00 UTC):

```yaml
      - uses: anthropics/claude-code-action@v1
        with:
          anthropic_api_key: ${{ secrets.ANTHROPIC_API_KEY }}
```

**Missing `prompt`.** With that input left out, the action waits for its `trigger_phrase` in a comment (`@claude` by default). An automated run needs a `prompt`, which makes Claude run on the event without a mention.

**No tuning.** The `claude_args` input is a string of CLI arguments handed straight to Claude Code. Allowed tools should cover exactly what the job needs and nothing more, which for a report means read-only. The job is unattended, so its permission mode shouldn't stop and ask, because nobody is there to answer. An argument such as `--max-turns 5` is also available to put a hard cap on the agent loop.

**Manual runs.** Adding `workflow_dispatch` is optional and lets anyone start the report from the Actions tab.

**Where the output goes.** The author expected a comment. A scheduled run doesn't post one on its own, so the rollup is read in that run's log.

Suggested version:

```yaml
name: Daily report
on:
  schedule:
    - cron: "0 9 * * *"
  workflow_dispatch:
jobs:
  report:
    runs-on: ubuntu-latest
    permissions:
      contents: read
      issues: read
      id-token: write
    steps:
      - uses: anthropics/claude-code-action@v1
        with:
          anthropic_api_key: ${{ secrets.ANTHROPIC_API_KEY }}
          prompt: "Generate a summary of yesterday's commits and open issues"
          claude_args: |
            --allowedTools "mcp__github__list_commits,mcp__github__list_issues"
```